An intern at a birdwatching-guide startup keeps a hand-typed list of Claude model names in a team wiki, and nobody trusts it. She would rather fetch the names by script, but she holds only read-only access and assumes she has to ask for more.

No upgrade is needed on Claude Models on Google Cloud (Anthropic managed). Two Google Cloud IAM permissions cover model lookups, and every predefined role has both: `roles/claude.admin`, `roles/claude.user` and her own `roles/claude.viewer`.

```http
GET /v1/models             # models.list
GET /v1/models/{model_id}  # models.get
```

The first route lists models, and the second looks up a single one by its ID. Both verbs, `list` and `get`, are read-only, which is why the Viewer role includes them. Her access does stop short of trying a model out: sending a prompt with `POST /v1/messages` requires `messages.create`, which Viewer doesn't hold.